**Q: Am I correct that a PRD from write-spec says who should resolve each unanswered item, instead of just listing loose ends? And where do dates go?**

Correct. The write-spec skill in Anthropic's product-management plugin (anthropics/knowledge-work-plugins) gives its product requirements document (PRD) an Open Questions part, where each unresolved question is tagged with who needs to answer it: engineering, design, legal or data. Dates belong under a separate heading, Timeline Considerations, which covers three things: hard deadlines, dependencies and phasing. These two parts are the last of the PRD's eight.